# Worked example: tracing a two-page backfill of the Compliance API Activity Feed

A job with no saved position begins reading the Compliance API Activity Feed, which lists an organization's activity newest first. Its position marker, the cursor, is null, so the opening request omits `after_id`:

```text
GET /v1/compliance/activities?limit=100
```

Suppose the response has `has_more` set to true and a non-null `last_id`. The job stores the `data` array, adopts `last_id` as its cursor and continues to older entries:

```text
GET /v1/compliance/activities?after_id={cursor}&limit=100
```

This time `has_more` is false. The job stores the data and checks `last_id` again: a non-null value replaces the cursor, whereas a null one leaves the earlier cursor in place. The loop ends, and only now is the cursor persisted.

Grouping the stored rows by organization turns up cases that the job must tell apart. A `claude_chat_created` row has an `organization_id` naming where the chat was created. A row for an activity that belongs to a member's account has `null` there, because it is tied to no organization. Had the job used a key restricted to one organization, it could also have received copied activities, whose `organization_id` is the organization that the copy was made for. In every case `organization_uuid` has matching scope in UUID form.

Grouping by person needs care as well. An `sso_login_initiated` row happened before sign-in completed, so its actor type is `unauthenticated_user_actor`. The job reads the address from `unauthenticated_email_address`, and finds `ip_address` and `user_agent` beside it.